**Checklist: capturing a Claude Mythos 5 baseline before moving to Claude Mythos 5.2**

Claude Mythos 5 arrived on June 9, 2026, presented as the most capable model for cybersecurity and biology research and restricted to verified organizations. Claude Mythos 5.2 has since become the current Mythos model. Before following Anthropic's migration guide, which sets out what changes between the two, write down how the existing integration works.

- [ ] **Find every model ID.** Search the code and configuration for `claude-mythos-5`. That string is the full ID on the Claude API, Microsoft Foundry and both Google Cloud offerings (Google managed and Anthropic managed). The search also matches `anthropic.claude-mythos-5`, the prefixed form that only Amazon Bedrock uses.
- [ ] **Note the thinking setup.** Claude Mythos 5 has always-on adaptive thinking, meaning that the model decides how much to think and the effort parameter steers it. Record whether each call sets effort or relies on the Claude API default of `high`. Flag any leftover reference to `budget_tokens`, which is the manual extended thinking mode of earlier models.
- [ ] **Save the rates behind current invoices.** Per million tokens, Claude Mythos 5 charges $10 for input, $50 for output, $12.50 for a 5-minute cache write, $20 for a 1-hour cache write and $1 for a cache read.
- [ ] **Remove any fixed cache read percentage from cost dashboards.** The $1 read price is 10% of the Claude Mythos 5 input price. On Claude Mythos 5.2 the share is 2.5%, as it is on Mythos 5.1, Claude Fable 5.2 and Fable 5.1. Claude Opus 5.6, Opus 5.5, Sonnet 5.6 and Sonnet 5.5 use 5%. Store the percentage per model.